Claude Opus 5.5 at `low` effort reached 68.7 on Chartography, Surge AI's chart-reading benchmark, for about $0.03 USD a chart in Anthropic's runs on Claude Managed Agents. At the same effort level, Claude Fable 5.1 scored 62.5 for $0.15 USD and Claude Opus 5 scored 49 for $0.16 USD. For a higher reference point, Claude Fable 5.1 alone at `high`, its default, averaged 80.0 across three runs on October 7, 2026. These scores compare only among Anthropic's own configurations, not with the published leaderboard.